**Q: Is there a way to sanity-check my subagent files before I launch Claude Code? One of mine just never shows up.**

Yes. Point `claude plugin validate` at the `agents` directory that holds your subagent definitions:

```bash
claude plugin validate .claude/agents
claude plugin validate ~/.claude/agents
```

It finds files whose frontmatter doesn't parse, which Claude Code would otherwise skip. Two limits matter. The command looks only at the directory you pass, so validating the project folder tells you nothing about your user folder; run it once for each. It also stays quiet about a file whose frontmatter parses but lacks a `name`. Claude Code treats such a file as documentation and skips it, so if validation passes and the subagent is still missing, check for `name` by eye.